The end of your OAuth app's review is the moment to ask again for a review of your connectors. The situation arises like this: you had a connector review request open, a change to the app started a review of the app, and the connector request was canceled as a result. Once that app review has finished, make a fresh connector review request. This sequence applies to sign-up from your connector, the beta feature behind the **Continue with Claude** dialog box shown to people who add your connector in Claude.